Claude Fable 5.2 is priced at $8 per million input tokens and $40 per million output tokens. Its adaptive thinking, in which the model decides how much to think as steered by the effort parameter, is always on. Effort defaults to `high` on the Claude API. The model has a Jun 2026 knowledge cutoff, a 1M-token context window, and a 128K max output on the synchronous Messages API.